**Comparison: tools for writing and reviewing code in the Powered by Claude directory**

Anthropic's Powered by Claude directory on claude.com lists businesses that use Claude, and many of them serve software developers. Their descriptions fall roughly into tools that write code and tools that review it. The figures below are the companies' own claims.

| Product | Role | How its listing describes it |
|---|---|---|
| Cursor | Writing | An AI-powered code editor built by Anysphere |
| Augment Code | Writing | AI-powered coding assistance and development tools |
| Devin | Writing | An autonomous AI software engineer that can write, run and test code |
| Factory | Writing | Software development agents that automate coding tasks |
| Blitzy | Writing | The first autonomous software development platform for large, complex enterprise codebases |
| CodeRabbit | Review | Context-aware automated reviews that it claims cut review time and bugs in half |
| Ellipsis | Review | Reviews code, fixes bugs, tracks engineering productivity and automates workflows |
| Greptile | Review | Code review and repository analysis, with intelligent code search and analysis to help developers understand large codebases |

Ellipsis gives two numbers: installation in over 67,000 repositories, and an average increase in engineering velocity of 20%.

Blitzy lays out its process step by step. The platform first takes in millions of lines of code and maps every dependency. Thousands of specialized agents then plan, build and validate production-ready code under its orchestration. According to Blitzy's listing, Claude is at the core of this work: it maps entire codebases relationally, and it writes, refines and tests code before handing it back to engineers. Both Blitzy and Greptile address large codebases, Blitzy by building in them and Greptile by helping developers understand them.